**Does Claude's linked billing beta cover batch jobs too? I assumed any API usage could be charged to the customer.**

No, the coverage is narrower than that. Linked billing, which lets a product built on the Claude API charge usage to a customer's Claude Platform organization, is in beta for requests to `/v1/messages` and `/v1/chat/completions`. Message Batches can't bill the customer, and neither can billable code execution. Even on the two supported endpoints, it works only when the customer's organization and the product's organization both pay Anthropic directly. Anthropic's November 17, 2026 announcement adds that some other things aren't supported in beta.